Building OpenTelemetry for PHP in code leaves you with no propagator registered. A setup that traces Claude API calls from the Anthropic PHP SDK therefore names one explicitly alongside the tracer provider. The one to use is the instance returned by `TraceContextPropagator::getInstance()`, passed to the `setPropagator` method of the `Sdk` builder before global registration.

```php
use OpenTelemetry\API\Trace\Propagation\TraceContextPropagator;
use OpenTelemetry\SDK\Sdk;

Sdk::builder()
    ->setTracerProvider($tracerProvider) // a TracerProvider built earlier
    ->setPropagator(TraceContextPropagator::getInstance())
    ->buildAndRegisterGlobal();
```